**Q: Can Claude Code attach a file to a web form in Chrome? I assumed uploads wouldn't work from a remote session.**

Uploads work in both local and remote sessions, because Claude Code reads the file and sends its contents to the browser. With the Chrome integration connected, Claude can attach files from your machine to upload fields on a page:

```text
Open the bug tracker at bugs.example.com, create a new issue,
and attach logs/session.log to it
```

A single upload can include up to 10 MB of files in total. The session must also be allowed to read the file, so permission rules that deny `Read` access block uploading it. Claude also refuses files with multiple hard links and, in v2.1.293 or later, files with credential-style names or folders.